Olumide, an analyst teaching himself Python automation, has defined an agent object that links a prompt, Claude and an output parser. He is about to write his own loop around it to run the search function, and asks a colleague whether LangChain has a next step for this.

It does. In the Claude Cookbook tutorial "Claude RAG agents with LangChain v1" (March 14, 2024, `langchain` 0.1.11), the finished XML agent, which uses `claude-opus-5-5`, is handed to an `AgentExecutor` together with the original tools list. The class is imported from `langchain.agents`:

```python
from langchain.agents import AgentExecutor

agent_executor = AgentExecutor(agent=agent, tools=tools, verbose=True)
```

The `tools` argument is the original list of tools, `[arxiv_search]` in the tutorial, and not the name-and-description string made for the prompt. Olumide then uses the agent through the executor's `invoke` method.